**Code only, in one of three forms: an example goal for prompt evaluation**

A reply that contains nothing but code, with no header above it, no footer below it, and no explanation, is the target of the example prompt used to teach prompt evaluation in Claude Academy's "Claude with Amazon Bedrock" course. A user describes an AWS-related task, and the answer should arrive as a regular expression, a JSON configuration, or a Python function. The course treats the code-only rule as the key requirement for this AWS code prompt.